# Bucket, record and pointer: three things to keep apart in EFS storage

Customer-owned storage for Enterprise Frontier Safeguards (EFS, in beta) involves three separate objects. Retiring an Amazon S3 bucket through the Claude Admin API is easier to follow once each object is matched to the step that changes it.

**The pointers live on the workspace.** A workspace names a bucket in `inference_data_privacy.safeguards_storage`, in `inference_data_privacy.transcripts_storage`, or in both. Detaching rewrites these pointers: each field that names the bucket is set to `{"type": "internal"}`, and both can change in one workspace update request.

**The record lives with Anthropic.** It is called an External Storage, with an ID such as `estrg_01SDCCSbTxrXDpWc1phhtcfK`. Deleting it removes what Anthropic has recorded about the bucket. The bucket is not deleted.

**The cloud resources are yours.** These are the bucket, its KMS key and its IAM roles. Once any workspace has used the bucket, the bucket name, the key and the roles should be regarded as tied to your organization.

The four retirement steps move through these objects in order:

| Order | Step | Object affected |
| --- | --- | --- |
| 1 | Detach the bucket from each workspace | Workspace fields |
| 2 | Keep the bucket while it drains | None; bucket and access stay |
| 3 | Delete the External Storage | Anthropic's record |
| 4 | Remove Anthropic's access | IAM roles |

Step 3 depends on step 1, since Anthropic refuses to delete the record of an `active` bucket. Step 4 waits for step 3 to finish.